**What the content capture setting does not remove from Cowork events**

The content capture setting for Claude Cowork's OpenTelemetry export, controlled by the `otlpContentCapture` device policy on Team and Enterprise plans, has no effect on three items. User email addresses, the paths of connected folders, and API error messages are included whatever it is set to. An API error message can sometimes repeat part of the request that caused it, so an organization concerned about that should filter or redact at its collector.